# Reading the Output of `/claude-api prompt-audit`, Part by Part

The `prompt-audit` command belongs to the Claude API skill that ships with Claude Code. It examines a project's prompts and request code and tells you which parts were written for another model.

```text
$ claude
> /claude-api prompt-audit
```

A sample run against a support-desk project aimed at Claude Opus 5 shows what comes back.

**Findings.** The run listed 10 and singled out three. The request code used `budget_tokens`, which returns a 400 error on Claude Opus 5, so the code could not run on its own target model. The prompt contradicted itself, for instance by asking for a complete recap and a three-sentence maximum. And a `<scratchpad>` reasoning scaffold and a mandatory 6-step procedure fought the model, forcing four tool calls on a "where's my package" ticket.

**A diff.** Proposed edits follow the findings. Here is one hunk:

```text
-After any refund or escalation, verify twice before submitting: re-fetch
-the order, re-check every figure in your reply against the fresh lookup,
-and review the reply a second time for errors.
+Before submitting a refund or an escalation, re-fetch the order and confirm
+every figure in your reply matches the fresh lookup.
```

The deleted lines are typical stale text: over-specific instruction added to make up for an older model. "Be maximally thorough," compulsory step sequences and home-made scratchpads belong to the same family. A newer model obeys such wording literally, and you pay for additional tool rounds and writing that add no accuracy.

**A list of what stayed.** The command names what it left alone on purpose, here the refund window, the tone requirement and the quality bar. What you review is a patch, not a rewritten prompt.